Admin API keys are the credential for calling the Compliance API from a Claude Console organization that sits outside a Claude Enterprise tenant. Such an organization lacks a parent organization, which in a tenant is the container at the top that centralizes identity. The term for an organization in this position is a standalone Claude Console organization.